A chess coaching app never told Claude how hard to work on a position; it accepted the default on Claude Opus 5. Its live commentary feature also asks for quicker responses. The developer wants analysis quality to be a deliberate choice after switching to Claude Opus 5.6.

The setting in question is the effort level. Set it explicitly when migrating Messages API code from Claude Opus 5, 4.8, 4.7, 4.6, 4.5, Claude Sonnet 5.5, or Claude Sonnet 5. Claude Opus 5.6 has a lower default effort than Claude Opus 5, and a given level doesn't mean the same amount of thinking on every model. Begin at `medium`, then compare quality, cost, and latency on real positions.

The commentary feature uses fast mode. From Claude Opus 5.5, 5, or 4.6, check any requests that ask for fast mode as part of the migration.